**Comparing the three states of `risk_detection.serve`**

Whether a self-hosted Claude Managed Agents server offers risk detection, its review of agent sessions for risky acts, depends on `risk_detection.serve`. The setting also changes how the server treats `risk_detection.retention_age`, which sets how long reviews and past checks are kept.

| State | Feature offered | `retention_age` under `672h` |
| --- | --- | --- |
| Not set | On if the server can run it | When the feature is offered, `672h` is used instead, and data is still deleted |
| `true` | Requested explicitly | The server doesn't start |
| `false` | Off | Deletion that you set up continues when risk detection is turned off |

**Explicit `true` is the strict choice.** Besides a short retention age, two other conditions block startup: a `mail` section in which only one of `mail.username` and the password is set, and a server that is set up for several tenants.

**Leaving it unset is not a safeguard for data.** A short value is raised to `672h` rather than ignored. Deletion begins about a minute after you apply the change and can't be undone.

**Keeping everything is the default.** With no `retention_age`, your database holds reviews with no expiry, including reviews of sessions that you have since deleted.

**No state removes the availability limits.** Risk detection isn't available with your own authorization service, on a server set up for several tenants, or on one that rejects calls with no workspace. When `inference.provider` is `gateway`, the **Risk detection** page appears, yet every check fails immediately.